**Supplying tools and a concurrency limit yourself**

`EnvironmentWorker` manages the tool context and toolset for you, but one lower-level SDK helper in self-hosted Claude Managed Agents (beta) leaves that setup in your hands. You create the `AgentToolContext`, call the toolset function (`beta_agent_toolset_20260401(env)`, TypeScript `betaAgentToolset20260401(ctx)`, Go `agenttoolset.BetaAgentToolset20260401(env)`), and pass the result as `tools` (Go: `Tools`). Concurrency is capped through `max_concurrent_calls` (`maxConcurrentCalls`, `MaxConcurrentCalls`), exactly as on `EnvironmentWorker`. That helper is the session tool runner: `client.beta.sessions.events.tool_runner()` in Python, `client.beta.sessions.events.toolRunner()` in TypeScript, `client.Beta.Sessions.Events.NewToolRunner()` in Go.